# Support conversation: a very old Docker Compose install moves to 0.20.0

*An operator runs self-hosted Claude Managed Agents on Docker Compose, on a release earlier than 0.13.0, and talks the plan over with a colleague.*

**Operator:** Must I install each release in between?

**Colleague:** No. Because you're starting below 0.13.0, though, you have one extra task: follow `CHANGELOG.md` in the 0.13.0 archive, in addition to the changes for the later releases.

**Operator:** My clients reach port 8400 from other machines. Does that survive?

**Colleague:** Not directly. On Compose, releases after 0.14.0 listen on port 8400 only at `127.0.0.1`. Remote clients need a TLS proxy on the Docker host.

**Operator:** We never configured an encryption key.

**Colleague:** The new server won't start without one. Set `CMA_STORE__CREDENTIALS_ENCRYPTION_KEY`, which is among the database settings. Since you had no key before, the credentials you've stored won't work until you run this after the upgrade:

```bash
cma-server reseal
```

**Operator:** That command name is new to me. Ours all say `cma-onprem`.

**Colleague:** Releases after 0.15.0 renamed `cma-onprem` to `cma-server`. Search your scripts, imports, and alerts for anything that names a command or an SDK helper package, and update it.

**Operator:** We also wrote our own Compose file and mount a few files into the stack.

**Colleague:** Then update the earlier Compose paths in them. If you leave them, the new stack doesn't find your files. The Kubernetes side has its own conditional step from the same release: with `egress.mode: gateway`, the sandbox values file has to name the server's Services, or `helm upgrade` fails.